A bare `new Client()` in the Anthropic PHP SDK, with no tracing arguments at all, is how the client is constructed once an OpenTelemetry tracer provider has been registered globally. The registration happens earlier in the program, before the first Claude API call to be traced. It uses the `OpenTelemetry\SDK\Sdk` class: open a builder, hand it the provider and the trace context propagator, then finish with `buildAndRegisterGlobal()`.

```php
use Anthropic\Client;
use OpenTelemetry\API\Trace\Propagation\TraceContextPropagator;
use OpenTelemetry\SDK\Sdk;

// $tracerProvider was built earlier in the bootstrap code.
Sdk::builder()
    ->setTracerProvider($tracerProvider)
    ->setPropagator(TraceContextPropagator::getInstance())
    ->buildAndRegisterGlobal();

$client = new Client(); // no tracing options passed
```